**Facilitator and Maintainer in an MCP Working Group**

Facilitators and Maintainers are the two roles responsible for organizing a Model Context Protocol (MCP) Working Group so that it meets expectations, according to SEP-1302, a Final proposal created on 2025-08-05 and preserved as a historical record. A Facilitator holds an informal role and shepherds or speaks for the group. A Maintainer is an official representative from the MCP steering group. Not every group is required to have a Maintainer.